At a film archive, an engineer named Renée starts agent sessions that read catalog files stored in S3, and she sends the first instruction along with the request that creates the session. The request succeeded, so she assumed the working environment was up. A colleague asked whether that conclusion is safe.

It is not. In the beta Claude Managed Agents API for Amazon Bedrock, her call is Create Session, `POST /anthropic/v1/sessions`, and her first instruction travels in `initial_events`. When the session has an `s3_mount` or `s3_object` resource, such a request tries to start the session's sandbox but does not wait for it. Should the sandbox fail to start, the session is still created. A successful response tells Renée that the session exists; it does not confirm that the sandbox is running.